Developers' organizations in the Claude Console have administrative chores that a program can take over. For spending and token figures, it calls the Usage and Cost Analytics API. For activity records, it calls the Compliance API, provided its Console Admin API key was created after that API was turned on; reading chats and files as well is a Claude Enterprise capability. For members, workspaces and the Developer API keys that call Claude, the program uses the Admin API.